**Q: I believe the Pitch Agent's pre-formatting checklist goes beyond typos, checking that totals add up and that each number can be traced. Do I have that right?**

A: You do. Those checks fall under two categories of the Mapping Verification Checklist in the pitch-deck skill (anthropics/financial-services repository). Logical Consistency has four items: included vs. excluded segments are logically coherent, historical data precedes projected data chronologically, comparison data uses consistent time periods, and totals and subtotals sum correctly. Source Attribution has three: every data point can be traced to a source, source names and publication years are recorded, and footnote numbers are assigned for special notes.